The Wix connector is an entry in the Claude marketplace on claude.com. Its page carries an "Add to Claude" option, and its tagline reads "Create a website or online store, get a domain, and manage it all on Wix." The tagline names three activities: building a site or a store, obtaining a domain, and managing both on Wix.